For adding a bill or an invoice to the books, Claude has `create_a_bill` and `create_an_invoice`, and for their payments it has `create_a_bill_payment` and `create_an_invoice_payment`. New customers, vendors and products correspond to `create_a_customer`, `create_a_vendor` and `create_a_product`. Contracts and credits correspond to `create_a_contract`, `create_a_credit_memo` and `create_a_vendor_credit`, while `create_field` and `create_field_value` are named for fields and their values. All twelve appear in the tool list of the Rillet plugin on the Claude marketplace.